**Where a refused Sonnet request can be routed**

A developer who builds a `fallbacks` list for Claude Sonnet 5.5 can put only `claude-sonnet-5` in it. With Claude Sonnet 5.6 as the requested model, the list may draw on `claude-sonnet-5-5` as well as `claude-sonnet-5`. The same limits decide where a retry can redeem fallback credit after a refusal. On Claude Platform, these allowed targets are known as the requested model's permitted fallback models.